**`client.beta.organization.connectors` in the Anthropic TypeScript SDK**

`connectors` is a beta resource that reads an organization's connectors. `retrieve(connectorID, { ...params })` sends GET /v1/organizations/connectors/{connector_id} and returns a single `BetaConnector`. `list({ ...params })` sends GET /v1/organizations/connectors and returns a `BetaConnectorsPageCursor`. The connector ID is needed for `retrieve` only, where it precedes the params object.

```ts
// -> BetaConnector
await client.beta.organization.connectors.retrieve(connectorID, { ...params });

// -> BetaConnectorsPageCursor
await client.beta.organization.connectors.list({ ...params });
```